Span export from the Claude API can switch off without anyone in the organization touching it. This happens when nothing has been delivered successfully for 24 hours because every attempt failed, or when the receiving OTLP endpoint replies with a status in the `3xx` range. Those two events are the API's triggers for automatically disabling an OpenTelemetry destination, the endpoint configuration that receives the spans. Hovering over **Disabled** in the Claude Console shows the reason.